Searching the codebase for "system" returns four hundred hits in a machine-shop parts ordering agent built on `claude-opus-5-5`. The Claude API keeps rejecting its chats with a 400 error about a thinking block "bound to a different conversation", which means content before that block changed after Claude produced it.

The error can name what changed, but the developer still needs the line responsible. Claude Code has a command for this. First comes an update:

```text
claude update
```

Then, in Claude Code inside the agent's repository, the developer runs:

```text
/claude-api preserved-thinking-migration
```

The command helps find where the code makes the change that fails preserved thinking's prefix check. Looking by hand is the other route. Once the spot is found, the code has to stop making that change and send an update at the end instead, or new conversations can get the error too.